Three fields make up the body of the minimal example that opens a session in Claude Managed Agents, under the `managed-agents-2026-04-01` beta. One says which existing agent to use, one gives the environment's ID, and one enables async tools:

```json
{
  "agent": { "type": "agent", "id": "agent_abc123", "version": 1 },
  "environment_id": "env_abc123",
  "async_tools": { "type": "enabled" }
}
```

Their names are `agent`, `environment_id` and `async_tools`. Posting this body to `https://api.anthropic.com/v1/sessions` yields an object whose `id` identifies the new session, with a value like `sesn_abc123`.